The `Origin` header determines whether the Claude API's two browser rules apply to a request. One rule requires `anthropic-dangerous-direct-browser-access: true`. The other is the block on browser requests imposed by some organization and workspace settings, such as HIPAA readiness. Both cover only requests that include `Origin`. Browsers add this header, while server-side HTTP clients normally leave it out.